A help desk lead at an architecture firm hears from a designer who says he is unable to ask for a particular connector from the connector directory. She wonders whether the organization has a setting that does this.

In the Claude Connectors API, the object with that effect is a Connector Request Block, typed as `BetaConnectorRequestBlock`. It stops the organization's members from asking for one directory connector. To see whether one is in place, an administrator calls `GET /v1/organizations/connector_request_blocks/{directory_connector_id}` with the connector's `mcpd_` ID and the header `anthropic-beta: ce-connectors-2026-09-16`. The call returns the block, or `404` when the connector is not blocked.

The Connectors API is a beta for Claude Enterprise organizations only, and it excludes Claude Platform (Claude Console) organizations and those with HIPAA readiness enabled.